# Briefing: What "Getting Started Pattern (Single Module)" Covers

**What it is.** "Getting Started Pattern (Single Module)" is an example filed under the rivet-sdk skill of the Zoom plugin. That plugin lives in the partner-built folder of knowledge-work-plugins, a GitHub repository published by Anthropic. The example is deliberately minimal: it bootstraps Zoom Rivet for Team Chat and includes support for OAuth installation. The client it creates is a `TeamChatClient`, held in a constant called `teamchatClient`.

**How OAuth installation is set up.** A nested object named `installerOptions`, passed to the client constructor, carries the installation settings. It has two fields in the example, each read from an environment variable:

```javascript
installerOptions: {
  redirectUri: process.env.RIVET_REDIRECT_URI,
  stateStore: process.env.RIVET_STATE_STORE_SECRET,
},
```

The redirect URI is therefore taken from `RIVET_REDIRECT_URI`, while `RIVET_STATE_STORE_SECRET` provides the value of `stateStore`.

**What the event subscription needs.** The example lists Marketplace wiring that it treats as required. One item concerns webhooks: the developer adds an endpoint URL to the event subscription, and `/zoom/events` must be its suffix.

**Where developers commonly go next.** The extension that the example describes as common is calling the Zoom API through typed wrappers, reached from the client's `endpoints` property. Its illustration retrieves the user's channels by awaiting `listUsersChannels` on `chatChannels`, with `"me"` as the `userId` path value:

```javascript
const channels = await teamchatClient.endpoints.chatChannels.listUsersChannels({
  path: { userId: "me" },
});
```